**Checking a browser-level setting**

Kenji is a freelance developer finishing a coaching site with Zoom meetings built into the page. He has already trimmed his own interface code, and he wonders whether some configuration outside the layout could still matter for performance.

One item to check comes from "Web: Performance and CPU (Meeting SDK)", a reference in the Zoom plugin for Claude in Anthropic's knowledge-work-plugins repository. Among its general levers it lists: "Ensure SharedArrayBuffer / cross-origin isolation is configured when required". The condition matters: the advice applies when that configuration is required, and is not stated as a rule for every integration.

For details, the reference points to another file, `sharedarraybuffer-gallery-view.md`. Kenji's next step is to open that file. The performance reference also has him clarify early whether gallery view is required, along with the expected participant count.